**Stream Session Thread Events (Claude API beta)**

Stream Session Thread Events, in the Claude API beta reference, streams the events of a single session thread. It is a GET request whose path takes a `session_id` and a `thread_id` and ends in `/stream`:

```
GET /anthropic/v1/sessions/{session_id}/threads/{thread_id}/stream
```

On this stream, the result of a built-in tool call can be either a `user.tool_result` event or an `agent.tool_result` event, so the consumer should handle both kinds.